**Questions and answers on "Verifier Patterns — Olympiad Subset"**

*Where is this document found?*
It is the reference file `verifier_patterns.md` in the math-olympiad plugin, part of Anthropic's claude-plugins-official repository on GitHub.

*Who is meant to use it?*
It is written for a verifier with no tools, only reasoning. Each pattern is a check run mentally on a candidate proof, aimed at what the file calls "the specific ways proofs go wrong that self-verification misses."

*Why does it hold 13 patterns?*
The file says they were taken from a larger set of 59 patterns from real research sessions. These 13 are the ones that work without grep, fetch or compute.

*How can a verifier test a sweeping theorem without computing anything?*
Pattern 4, "Would it prove a famous open problem?", specializes the theorem to the best-known object in its class; the file names ζ(s), the Ramsey number and the Collatz map. The question is whether the specialization would settle a known open problem. The verifier looks for the step that relies on a generic property and asks whether the canonical hard instance has that property. The file states, "The gap is always where it doesn't."

*What if a proof says that an example satisfies a cited theorem?*
Pattern 5, "Outside the hypothesis class", says not to trust the label. The verifier copies out the theorem's hypothesis verbatim, re-derives it from the definition for each claimed instance, and stays alert to near-synonyms such as "entire" versus "analytic on a domain" or "bounded" versus "bounded on the line". The file's example is "f is entire of order ≤1, so by Thm 3.1…", where Thm 3.1 needs f analytic in a full disk around 0 and a natural boundary on the imaginary axis rules that out.